An accounting student interning at a fitness equipment company notices that the draft report shows all sales as one number, although the company earns money from several kinds of business. She wonders whether any standard calls for breaking it apart.

The financial-statements skill in Anthropic's finance plugin (GitHub repository anthropics/knowledge-work-plugins) covers this under its common income statement presentation considerations, as revenue disaggregation, which means splitting total revenue into categories. The skill notes that ASC 606 requires it and states the test for the categories, which must "depict how the nature, amount, timing, and uncertainty of revenue are affected by economic factors."

Her task is therefore to check proposed categories against those four attributes: nature, amount, timing and uncertainty. The skill's own income statement template shows product revenue, service revenue and other revenue as separate lines above total revenue.